**Reviewing a colleague's cleanup script for our self-hosted Claude Managed Agents server. Half of the curl calls use an environment variable for the host and half hardcode Anthropic's API address. Does it matter?**

It matters, and the hardcoded half needs fixing before anyone runs the script. A request that goes to `https://api.anthropic.com` carries its credentials there, so your single sign-on token or your server's API key ends up sent to Anthropic.

This tends to come from pasting examples out of the Claude Managed Agents documentation, such as the ones for updating or archiving a session. Any request meant for a self-hosted server has to target `$ANTHROPIC_BASE_URL`, the variable that points your terminal at that server. Search the script for `api.anthropic.com` and replace each occurrence with the variable.